**How the shopping agent is layered on the Claude Agent SDK**

Anthropic's `anthropics/commerce-agents` GitHub repository defines a shopping agent, which a business embeds in its app for customers. The directory `shopping-agent/runtime-agent-sdk` holds the package `shopping_agent_sdk`, which runs that agent on the Claude Agent SDK. The work is divided in two. The SDK runs the loop, caching and skill loading. The package contributes the static prompt, skills, tool contracts and executor, which are the same ones used by the sibling `runtime-messages-api`, and it adds a console.

At run time the SDK starts the Claude Code CLI. The CLI hosts the loop and caching, along with a `Skill` tool that reads `.claude/skills/<flow>/SKILL.md`. Its `mcp__storefront__*` calls go to the host process, where `shopping_tools.py` is an in-process MCP server over `ShoppingToolExecutor`. Beneath that sits a `StorefrontBackend`, which is `MockRetail` by default and the deployment's own backend in production.

Skills reach the CLI through links. The function `ensure_project_skills` links `../skills/*` into the directory's gitignored `.claude/skills/`, and the options permit the `Skill` tool for those names. The static prompt from `shopping_agent.prompt` carries the same skill index, together with `SKILL_TOOL_ADAPTER` from `commerce_common/agent_sdk.py`, which points the model at `Skill` instead of `load_skill`.

Tools come from the shared registry. `shopping_tools.py` registers each contract in `shopping_agent.tools.registry`, with its description and schema, and omits only `load_skill`. Every call is executed through `ShoppingToolExecutor`. The options allow-list those tool names under `permission_mode="dontAsk"`, and `Skill` is the only built-in tool they mount.